**Local and cloud Claude Code sessions compared: where admins set policy**

Claude Code runs locally, in a terminal, IDE or desktop app, or in cloud sessions, where each task gets its own VM. Anthropic's enterprise guide to securing coding agents (November 23, 2026) gives the two kinds of session different control points.

| | Local sessions | Cloud sessions |
|---|---|---|
| Where policy is set | Managed settings | claude.ai admin settings |
| Turning them off | `disableDesktopLocalSessions` for the desktop app; not possible in the terminal | Cloud sessions toggle for the organization |
| Protecting credentials | Read deny rules on credential files, plus credential masking (`sandbox.credentials`) | Owners store keys as Network secrets on shared environments, never as environment variables |

An admin who sets `disableDesktopLocalSessions` has therefore stopped local sessions in the desktop app only. Developers can still start local sessions in the terminal.

For most controls, the guide describes two levels of central configuration on top of the defaults. The level called baseline supplies alternative defaults or a starting point that individual developers can build on. The level called locked sets rules that developers can't change.

Connectors illustrate the two levels. At baseline, `allowedMcpServers` is an approved list that accepts developers' additions. Once locked with `allowManagedMcpServersOnly`, only the entries the admin approved count. One category falls outside both levels: connectors delivered by the desktop app skip the list, and their limits are set in organization connector settings.